To find a Claude Desktop app session in the list at claude.ai/code and continue it from another device, connect it first from the app's Code tab. Both local sessions and SSH sessions qualify. The feature is Claude Code's Remote Control, and you switch it on by entering `/remote-control` or the shorter `/rc` in the prompt box. Entering `/remote-control` a second time disconnects the session.